Amara, a site reliability engineer, keeps getting confirmation requests in Claude Code from automated checks she doesn't remember writing. She has her own configuration, two plugins, and a few skills, and she can't tell which one is asking. Her screen has also been filling with notices that background checks finished.

These checks are hooks, actions that fire on events in a session. Claude Code 2.1.75 changed how both things appear. When a hook requires confirmation, the permission prompt now displays the hook's source: settings, plugin, or skill. Amara can read the prompt and see which of the three kinds it came from.

The same release suppressed completion messages from async hooks by default. They were not removed. She can still see them by running with `--verbose` or by looking in transcript mode when she needs to confirm that an async hook completed.